A freelance bookkeeper saw a no-cost trial mentioned on an Anthropic webinar page and wanted to know whether he had to give payment details and what would happen once the free period ran out.

The page for "Best Practices: Claude for Excel and Claude for PowerPoint" carried a 30-day free trial offer for Claude Pro. A valid payment method was required. The offer expired April 1, and it ended 30 days after redemption. Once the trial finished, the subscription renewed automatically at the then-current Claude Pro price, plus applicable taxes, and it continued until the subscriber cancelled. Cancellation was possible at any time in account settings, so that was where the bookkeeper could stop the renewal if he did not want to keep paying. The offer was subject to the Consumer Terms of Service.